"ID: title" is the form in which Claude cited knowledge base entries in Anthropic's IT support example of retrieval. Each entry in the prompt carried an `<id>` and a `<title>` next to its `<content>`, which gave Claude a label to report. An entry defined this way (content shortened):

```text
<entry>
  <id>1</id>
  <title>Reset Active Directory password</title>
  <content>1. Go to password.ourcompany.com ...</content>
</entry>
```

was identified in the example reply as:

```text
<kb_entry>1: Reset Active Directory password</kb_entry>
```